**An Existing Environment Under Terraform, from Installation to Deletion**

This sequence follows one environment that already exists as it is brought under the Anthropic Terraform provider's `anthropic_beta_environment` resource and later removed.

**Stage 1: Installation.** The configuration uses `source = "anthropics/anthropic"`, and `terraform init` fetches the provider from the Terraform Registry. That address is the only official one. It matters because a provider has access to the user's Anthropic credentials while it runs, and a copy installed from elsewhere could read them.

**Stage 2: Import.** The environment is imported with the `terraform import` command. In the documented form, `example_beta_environment` is an example resource name and the quoted placeholder stands for the environment's ID.

```shell
terraform import anthropic_beta_environment.example_beta_environment '<environment_id>'
```

**Stage 3: Ongoing management.** The resource exposes read-only attributes that describe the environment's history. Its `id` has the form 'env_...'. The values `created_at` and `updated_at` are RFC 3339 timestamps for creation and for the last update. A third timestamp in the same format, `archived_at`, gives the time of archiving and is null if the environment is not archived.

**Stage 4: Lifting protection.** The argument `deletion_protection` is `true` by default. While it is `true`, Terraform refuses to destroy or replace the environment, since doing so deletes it. The user sets the argument to `false` and applies that change first.

**Stage 5: Destruction or replacement.** Only after the previous change has been applied can Terraform destroy or replace the environment.